# macOS and Windows Compared: Claude Office Add-in Exports

The export scripts of the `claude-for-msft-365-install` plugin (in Anthropic's anthropics/financial-services repository) copy the Claude Office add-in's browser storage into a plain folder tree. The tree and the risks around it differ by platform. An origin, in what follows, is a page's `scheme://host:port`.

**Top-level grouping.** macOS exports are grouped by Office app, since each app has its own sandbox and keeps separate history, and then by website. Windows exports are grouped by signed-in Office account, then by website.

**Website folders.** On macOS a website folder such as `pivot.claude.ai` contains `claude-chat-history`, `claude-local-skills`, `claude-mcp-gateways`, `claude-memory` and `local-storage`. A non-default port stays in the folder name, as in `addins.contoso.com_8443`, because that port makes a different origin and a different store.

**localStorage.** On macOS it is per-origin, so `local-storage` holds nothing extra. On Windows it is one LevelDB per profile, shared by every origin, and cannot be filtered down to a single add-in. The Windows export copies it whole as a `Local Storage` folder beside the origin folders and prints its size on every run, the argument-less preview included. That folder can be deleted from the export if a data policy forbids it; everything else in the export is Claude-only.

**Clearing the Office add-in cache.** Windows keeps the add-in's storage inside the `Wef` folder, so deleting `Wef` removes chat history too, and an export should come first. On macOS the cache and the storage are separate trees, which makes clearing the cache harmless.

**What both share.** Neither layout mirrors the real paths; both are relabelled for readability. The true locations are nested under salted hashes on macOS and under `…\2\[n]\EBWebView\Default\` on Windows, so copying an export back over them will not work.